**When every pause loses a player**

Jonas builds a mobile trivia game in which a character comments on each answer. Testers say the character feels sluggish, and some tap away before the line appears. The comments are short and playful, and there are a great many of them, so he also has to watch his spending.

Claude Haiku is the right family for this feature. It is Claude's fastest model, built specifically for applications where response time is critical. It is also optimized for cost efficiency, which helps with a game that produces many short replies.

Jonas should know what Haiku trades away. It is optimized for speed and cost efficiency rather than maximum intelligence. Claude's highest level of intelligence belongs to Claude Opus, at moderate latency and higher cost. For quick banter in a game, the speed of Haiku matters more.